Once her analysis was done, a market researcher still had to share it with a colleague for review and then with the board, and she dreaded rebuilding it twice. Anthropic's demo with a hypothetical retail company shows how Claude Opus 5.5 handled those steps. Having found that new stores were drawing sales from nearby existing ones, Opus 5.5 turned the analysis into a document that holds charts and interactive elements alongside text. One element was a slider showing how sales change with the distance between a new store and an existing one. A teammate reviewed the doc at the same time. The manager in the demo then asked Claude to turn the doc into board slides that opened with the answer.